Tokens that last 600 seconds, carry the `workspace:developer` scope and act as a chosen service account are what Anthropic's sample Workload Identity Federation (WIF) rule, `gha-deploy`, sets up on Claude Platform. Each property is an argument, alongside `name`, `issuer_id`, `match` and `workspace_id`. The target is an object with a `type` and a `service_account_id`. All of it goes to `client.organization.federation.rules.create` in the Python SDK:

```python
import anthropic

client = anthropic.Anthropic()

target = {
    "type": "service_account",
    "service_account_id": "svac_01ABCDEFabcdef0123456789XY",
}

rule = client.organization.federation.rules.create(
    name="gha-deploy",
    issuer_id="fdis_01ABCDEFabcdef0123456789XY",
    match={
        "subject_prefix": "repo:my-org/my-repo:ref:refs/heads/main",
        "claims": {"repository_owner": "my-org"},
    },
    target=target,
    workspace_id="wrkspc_01JwQvzr7rXLA5AGx3HKfFUJ",
    oauth_scope="workspace:developer",
    token_lifetime_seconds=600,
)
print(f"id: {rule.id}")
```